A marketing agency's admin panel shows a label for each bundle of brand instructions uploaded to Claude. Two teams both want the label "Brand Guidelines," and the panel's form rejects duplicates and cuts text at 64 characters.

The bundles are custom Agent Skills, folders of instructions, scripts and resources managed through the Skills API on the Claude API. The form's rules match requests sent with the `skills-2025-10-02` beta header, where the label is `display_title`, limited to 64 characters and unique per workspace.

Once the header is removed, the label field is `display_name`. It allows up to 255 characters and does not have to be unique, so both teams can use the same wording. When `display_name` is left out, it is derived from the `name` in the Skill's `SKILL.md` file. The panel's code should rename `display_title` to `display_name` when it migrates.